An LLM, or large language model, is an AI language model with many parameters that was trained on vast amounts of text data. LLMs can carry out a variety of useful tasks, including generating human-like text, answering questions and summarizing information. Anthropic's Claude is based on an LLM that received two further kinds of training: fine-tuning, which is additional training on extra data, and RLHF (reinforcement learning from human feedback), which trains a model toward behavior consistent with human preferences.